A lab-inventory assistant on the Claude API must start reading a shared protocols file in conversations that began without a file-reading tool. Simply inserting the tool into `tools` is an edit to the conversation, the kind that replayed `thinking` blocks are checked against.

The supported route uses the beta `mid-conversation-tool-changes-2026-07-01`. The developer appends the new tool to `tools` with `defer_loading: true` and announces it with a `tool_addition` block. One condition applies: `tools` must already contain a non-deferred tool. The assistant's existing stock-lookup tool satisfies that.

Some older conversations have no such tool. For those, the developer moves the file's text out of the opening message or `system`, deletes all earlier `thinking` and `redacted_thinking` blocks once, between tool rounds, as a recorded strip, and adds the file reader as a regular tool in that same request.